A Java developer at a logistics company has been asked to build an internal web application on Vaadin 25, and she wants Claude to help with more than one part of the job: the look of the screens, the data-entry views, the tests and a check of the code afterwards. The Claude marketplace has a plugin for this called Vaadin Skills. It provides skills and tools for building high-quality Vaadin 25 applications with Java/Flow. Its scope matches her list: theming, visual design, form layout, browserless UI testing, and reviewing code for workarounds in places where Vaadin already has an API. To get it, she opens the Vaadin Skills listing at claude.com/marketplace/plugins/vaadin-skills and uses the "Add to Claude" link on that page.